**For my eleventh graders, I figured `k12-lesson-plan-creation` would trim the toughest passages or explain them up front. Does it?**

It is instructed not to. The non-negotiables for grades 9–12 English language arts lessons in Anthropic's `k12-lesson-plan-creation` skill require full texts at full difficulty: no excerpting around hard passages, no summaries in place of originals and no pre-explaining. The band also requires analysis of how and why, not just what, meaning the effect on a specific audience in a specific rhetorical context. A counterclaim is required by grade 11, which includes your students, and rhetorical analysis attends to audience, purpose and context.